# Email to a new teammate: three choices behind our session setup

Hi Amara,

You asked why our Claude Managed Agents code (beta, header `managed-agents-2026-04-01`, Python SDK) looks the way it does. A session is one instance of an agent inside an environment.

First, versions. Agents are versioned, and `agent=agent.id` as a bare string means "use the latest". That suits our experiments. Production names its version with an object:

```python
pinned_session = client.beta.sessions.create(
    agent={"type": "agent", "id": agent.id, "version": 1},
    environment_id=environment.id,
)
```

With `type`, `id` and `version` set, we control exactly what runs, and we can stage a new version's rollout on its own schedule. This sample targets the Claude API; most session samples need changes on Amazon Bedrock.

Second, models. Check this list before proposing a different one. Haiku has two supported IDs, `claude-haiku-5-5` and `claude-haiku-4-5-20251001`. Sonnet has `claude-sonnet-5-6`, `claude-sonnet-5-5`, `claude-sonnet-5` and `claude-sonnet-4-6`. Opus has the longest list: `claude-opus-5-6`, `claude-opus-5-5`, `claude-opus-5`, `claude-opus-4-8`, `claude-opus-4-7`, `claude-opus-4-6` and `claude-opus-4-5-20251101`. For Mythos, use `claude-mythos-5-2`, `claude-mythos-5-1`, `claude-mythos-5` or `claude-mythos-preview`. Fable offers `claude-fable-5-2`, `claude-fable-5-1` and `claude-fable-5`.

Third, cleanup. You noticed last month's test transcripts are still around. That is expected: sessions hold state, and transcripts stay until someone deletes them. For the same topic, know that sessions aren't eligible for zero data retention (ZDR), except for self-hosted Managed Agents under Legacy ZDR.

Best,
Jonas